**Q: I picked a permission mode when I kicked off a Claude Code cloud session, and now I regret the choice. Am I stuck with it until I start over?**

No, you can change it while the session is running. For a Claude Code cloud session outside Projects, the permission mode, which governs what Claude does without asking you first, is set from the mode dropdown. That dropdown serves both moments: you choose a mode when you create the session, and you can pick another one while the session runs.

This applies only to sessions outside Projects, the feature where Claude starts and keeps track of many cloud sessions for one body of work.